The cache read rate in Claude prompt caching is set per model as a percentage of that model's base input price. Claude Opus 4.6 charges 10%. Four models charge 5%: Claude Opus 5.6, Claude Opus 5.5, Claude Sonnet 5.6, and Claude Sonnet 5.5. Another four charge 2.5%: Claude Fable 5.2, Claude Fable 5.1, Claude Mythos 5.2, and Claude Mythos 5.1. Each estimate of caching cost has to use the rate of the model in question.